**Saving an agent's output files to disk with the Python SDK**

Retrieving what an agent produced on a self-hosted Claude Managed Agents server means walking through the session's files, skipping those that can't be downloaded, and streaming the rest into local files named by ID. Do this once outputs have synced, using a `client` aimed at your server. The preview Files API calls involved are `client.beta.files.list` and `client.beta.files.with_streaming_response.download`:

```python
betas = ["managed-agents-2026-04-01", "self-hosted-files-2026-12-09"]

for file in client.beta.files.list(scope_id=session_id, betas=betas):
    if not file.downloadable:
        continue
    with client.beta.files.with_streaming_response.download(
        file.id, betas=betas
    ) as content:
        content.stream_to_file(file.id)
```